**Questions from an AWS team before its first Claude API federation setup**

*Our services run on ECS, Lambda, and EKS. Does each need its own authentication method?*

No. Workload Identity Federation (WIF) lets an AWS workload authenticate to the Claude API by exchanging an OIDC identity token that AWS has signed. The recommended source of that token, the STS `GetWebIdentityToken` API, works wherever the workload has AWS credentials: Lambda, EC2, ECS, and EKS.

*Is there a shorter setup for the EKS services?*

Yes. EKS workloads can use the Kubernetes projected-token path, which takes fewer configuration steps. Its limit is that it functions only inside a pod, so it cannot cover the ECS tasks or Lambda functions.

*What has to be in place on the AWS side first?*

The workload, whether an EKS pod, ECS task, Lambda function, or EC2 instance, needs an attached IAM role. It also needs the `aws` CLI or an AWS SDK available inside it.

*Who can do the Anthropic part?*

Someone with permission to create service accounts, federation issuers, and federation rules in the Claude Console for your Anthropic organization. The issuer records who signs the tokens, the service account is the Anthropic identity the workload maps to, and the rule connects matching tokens to that account.

*Where are those three resources created?*

On the Claude Console's Workload identity page at `platform.claude.com/keys/workload-identity`. Click **Connect workload** and pick the **AWS** tile, and a wizard takes you through issuer registration, service account creation, and rule creation.

*Can we skip the wizard?*

You can send the same values to the Admin API.